A question about credentials, rules, repo permissions, scopes or identity profiles for @Claude maps to the reference file `identity-profiles.md`. When the question is instead about per-field inheritance, the resolution chain, agents or agent scopes, the matching file is `agents-and-scopes.md`. Both belong to the `config-guide` skill of the claude-tag-troubleshoot plugin in anthropics/claude-tag-plugins.